A team still running Claude Opus 4.5, Opus 4.6, Opus 4.7 or Sonnet 4.6 can already hold responses and tool inputs to a JSON schema. The same is true on Claude Haiku 4.5 and 5.5, Sonnet 5, 5.5 and 5.6, Opus 4.8, 5, 5.5 and 5.6, and versions 5, 5.1 and 5.2 of both Claude Fable and Claude Mythos. The Claude API feature that all of these models support is structured outputs. Organization type matters for two families, since a CMEK organization has no access to the feature on Fable or Mythos models.